**`budget_reached`**

`budget_reached` is the stop reason of a Claude Managed Agents session that has hit its budget, a hard cap on spend introduced on August 7, 2026. The cap is priced at public list rates and written in cents, so "500" stands for $5. On reaching it, the session pauses and starts no new model requests. Changing the budget or removing it resumes the session.